A naive reconnect, in Claude Managed Agents, means opening the session's event stream again after a drop and doing nothing else. It loses data without raising an error. The stream uses SSE (server-sent events), SSE has no replay, and the new stream begins from "now", so every event emitted during the gap is missed. A lossless reconnect adds two steps: it fetches the full event history with `events.list()` before consuming the live stream, and it dedupes on event ID as the live stream catches up.